**`token_endpoint_auth` in an `mcp_oauth` vault credential**

`token_endpoint_auth` sits inside `auth.refresh` of an `mcp_oauth` credential (OAuth for a Model Context Protocol server) created with the Claude API's beta endpoint `POST /v1/vaults/{vault_id}/credentials`. It describes client authentication at `token_endpoint`, the URL used to refresh the access token, and has three types:

- `"none"`: no client authentication.
- `"client_secret_basic"`: `client_secret` is sent with HTTP Basic authentication.
- `"client_secret_post"`: `client_secret` is sent in the POST body.

The last two require a `client_secret` of 1 to 512 characters.

```json
{
  "token_endpoint_auth": {
    "type": "client_secret_basic",
    "client_secret": "YOUR_CLIENT_SECRET"
  }
}
```